On some teams, one engineer posts what they learn about Claude Code, answers colleagues who want to know how it was done, and steadily widens the group of people actively using it. These three habits feed one another. The aim is to multiply the value of the engineer's normal work across the team, without making that person a support desk or giving them a second job. In the Claude Help Center's champion kit, an engineer who works this way is called a Claude Code champion.